The `bedrock-mantle` endpoint is where Amazon Bedrock serves Claude through the Messages API. Requests go to this path, with AWS-native authentication and billing:

```
/anthropic/v1/messages
```

This offering is named Claude in Amazon Bedrock. The `InvokeModel` and `Converse` APIs are not on this endpoint. They belong to a separate one, `bedrock-runtime`, which is covered under the name Claude on Amazon Bedrock.